Access to self-hosted Claude Managed Agents has to be requested, and your Anthropic account team is the contact for that request. Someone who belongs to a Claude Console organization that already has access does something different: they sign in to the Claude Console at platform.claude.com and switch to that organization.